**Q: I read through the demo agent in the openshell-policy quickstart, and it looks like it has no spending limit and runs shell commands without asking. Am I reading that right?**

You are. The openshell-policy demo in anthropics/claude-quickstarts exists to show one control, the sandbox: an NVIDIA OpenShell sandbox whose network policy is proved to stay inside a signed ceiling on what the agent may reach. The demo agent leaves `bash` on the toolset's default `always_allow`, and its Claude Managed Agents sessions have no budget. The quickstart's README advises setting both for your own agents, the `bash` permission and a session budget, in the way that the security guide describes.